Claude Haiku is the fastest and lowest-cost of Anthropic's Claude model tiers. It is optimized for speed and cost efficiency rather than maximum intelligence, which makes it a fit for high-volume, low-complexity work. Typical tasks are classification, extraction and routing. The current Haiku model is Claude Haiku 4.5, and its model ID for API calls is `claude-haiku-4-5`.